**A plugin scan check that silently stops matching (C#)**

A comparison against the string `credential-exposure` fails to match, with no error to signal it, after an upgrade to Anthropic C# SDK 13.21.0 (2026-12-14). The value was respelled `credential_exposure`, part of a move from hyphenated kebab-case to underscored snake_case for the field's values, so comparisons written with the hyphenated strings need updating. The field concerned is the plugin's `content_scan.reason`, which that release turned into an enum.